# Walkthrough: two questions behind a `web_fetch` call in Claude Managed Agents

When an agent in Claude Managed Agents calls `web_fetch`, two rules introduced on October 7, 2026 can stop the fetch. They ask different questions and return different error results to the agent.

## Has this URL appeared in the session?

The tool fetches only URLs that have already shown up in a qualifying place, such as the text of a user message, a `web_search` result, or a page that `web_fetch` returned earlier. The rule reduces the risk of data exfiltration. A URL fails the test if it appears only in Claude's own output, the agent's system prompt, an attached document, or the output of a tool such as `bash`, `read`, or an MCP tool. The agent then receives `url_not_in_prior_context`, and the remedy is to send the URL in the text of a `user.message` event.

## Is the host open to this environment?

In a cloud environment with `limited` networking, `allowed_hosts` applies to the web tools. A URL on a host that the list does not match produces `url_not_allowed`. Adding the host to `allowed_hosts` lets the tool reach it, with a side effect: the host also becomes open to the sandbox.

This second question depends on the environment. Self-hosted environments and `unrestricted` networking do not limit `web_search` or `web_fetch`.

## Following one URL

A user message names `https://example.com/pricing`, so the URL passes the first question. If the session runs in a `limited` cloud environment whose `allowed_hosts` does not match `example.com`, the call returns `url_not_allowed`, and resending the URL changes nothing.